Server tools on the Claude API require one step from the application to get running: enabling the tool in the request. The four tools in this group are `web_search`, `web_fetch`, `code_execution` and `tool_search`, and Anthropic's server handles their execution. A `tool_result` block, which is how an application reports the output of a tool that it ran itself, is never constructed by the application for any of these four.